**Second reference: the remedy for a saturated win rate**

A second reference is a frozen copy of a later variant's outputs, added to a pairwise eval of a Claude app. It is created when that variant wins close to 100% of the time against the original frozen reference (the saved baseline outputs), at which point the win-rate metric stops discriminating. The original reference is not replaced. Both win-rate columns, one against each reference, are carried forward into later rounds.